n8n's AI Workflow Builder, a chat-based tool for creating and debugging workflow automations, was built on Claude. Its first iteration went from concept to production in roughly two months, according to the Claude customer case study on n8n. The company was not new to AI at that point, having shipped AI features since 2023, but it saw making workflow building feel like a conversation as a more ambitious step.